**Our Claude API bill is growing. Is there documentation with actual measurements on cutting it?**

*I already know the list prices. What I want is evidence about which changes save money, and whether a different model or effort setting ends up cheaper per task.*

The Claude Platform cost optimization page addresses this:

```
https://platform.claude.com/docs/en/about-claude/models/optimizing-for-cost-and-intelligence.md
```

It covers measured cost levers, savings from caching and from batching, and cost-per-task comparisons across effort settings and models. Budget controls and guidance on using multiple models are there as well. One topic you might not expect from the title: the page also explains how to tell the model that time matters and how to show it the elapsed time.